Claude Haiku 5.5 runs with adaptive thinking switched on by default. Under adaptive thinking, the model itself determines when to think and how much thinking to do. Developers steer that depth through the `effort` parameter, whose default on the Claude API for this model is `medium`. Adaptive thinking differs from extended thinking, the manual `budget_tokens` mode found on earlier models. Thinking effort is one of the factors, together with prompt length and output length, that determine actual latency.